Lucinda merges two Claude for Government exports in a spreadsheet, and her lookup for `estimated_spend_usd_before_discounts` fails on one of them. That file has a column called `estimated_spend_usd` instead, with zeros on some rows, and she wonders whether it is a different measure.

The file is **This table**, downloaded from the **Analytics** page in the tenant admin portal (in beta). Its `estimated_spend_usd` column is the same estimate that the other files call `estimated_spend_usd_before_discounts`: usage on self-managed tiers, before any discount in the agreement, and not the invoice.

The zeros come from usage on Anthropic-managed tiers, which **This table** records as 0. In the other files, a line whose requests all ran on Anthropic-managed tiers has an empty amount instead, so Lucinda maps the names together and handles both cases.